Asking the Zoom API for meetings on a one-minute timer spends API quota on every check. The Zoom plugin's rate-limits reference, in Anthropic's knowledge-work-plugins repository, marks this as the pattern to avoid:

```javascript
// DON'T: Poll every minute
setInterval(async () => {
  const meetings = await getMeetings();  // Uses API quota
}, 60000);
```

Its advice is to receive events instead, for example through an `app.post('/webhook', ...)` handler that responds to `meeting.started` and returns `res.status(200).send()`. In short, the recommended replacement is Zoom webhooks.